**How to set up the Claude Cookbook Slack data analyst bot (Python)**

These steps prepare the Claude Cookbook bot that connects Slack to a Claude Managed Agents data analyst. A Slack workspace is required to run it.

1. Install the Python packages in the notebook:

```
%pip install -q "anthropic>=2.0.0" python-dotenv slack_bolt requests markdown-to-mrkdwn
```

2. Create a Slack app with Create New App → From a manifest, paste in the recipe's `slack_app_manifest.yaml`, and install the app to your workspace. The manifest turns on the required scopes and Socket Mode, in which Slack sends events over a WebSocket, so no public URL is needed.

3. Collect two tokens. Under OAuth & Permissions, copy the Bot User OAuth Token, which looks like `xoxb-...`. Under Basic Information → App-Level Tokens, generate a token with the scope `connections:write`, which looks like `xapp-...`.

4. Run `/invite @databot` in the channel where the bot should work.

5. Run the Cookbook's `data_analyst_agent.ipynb` notebook. It writes `ANALYST_ENV_ID`, `ANALYST_AGENT_ID` and `ANALYST_AGENT_VERSION` to `.env`, and the bot stops with a `RuntimeError` if any of the three is missing.

6. Run the setup code, which loads the tokens and builds both clients:

```python
import os
from getpass import getpass
from anthropic import Anthropic
from dotenv import load_dotenv, set_key
from slack_bolt import App

load_dotenv(override=True)
for key in ("SLACK_BOT_TOKEN", "SLACK_APP_TOKEN"):
    if not os.environ.get(key):
        os.environ[key] = getpass(f"{key}: ")
        set_key(".env", key, os.environ[key])

client = Anthropic()
app = App(token=os.environ["SLACK_BOT_TOKEN"])
```

A token that is missing triggers a prompt and is then saved to `.env`, so a restart does not ask again. Adding both tokens to `.env` beforehand skips the prompt. Never commit `.env` to version control; the recipe already lists it in `.gitignore`.